**Q: I've been assuming Claude Opus 4.6 clicks more accurately than Sonnet 4.6 in computer use, since it's the stronger reasoner. Am I right?**

Anthropic's internal testing pointed the other way. In the May 13, 2026 guide "Best practices for computer and browser use with Claude", Anthropic reported that Claude Sonnet 4.6 tended to be more mechanically precise at clicking, meaning better spatial accuracy and fewer near misses. Claude Opus 4.6 did bring stronger reasoning, so that part of your assumption holds.

Sonnet 4.6 was also more robust than Opus 4.6 when source images required heavy downscaling, as happens with captures from 4K+ displays. These results come from Anthropic's internal experimentation, and Anthropic says its findings may be updated as new models and techniques emerge.